**Q: What does error -32021 from an MCP server mean?**

Code `-32021` is `MissingRequiredClientCapabilityError`. In Model Context Protocol version `2026-07-28`, a server returns it when it needs a capability that the request's `clientCapabilities` did not declare. Elicitation is one example of such a capability. The error names the missing capabilities, so read it to see what the server expected.

Clients declare capabilities on every request, in the `_meta` field `io.modelcontextprotocol/clientCapabilities`. Inspect that field along with the server's `server/discover` response to verify that both sides declared what you expect. Leaving the field out entirely is a separate failure, rejected with `-32602` (Invalid params).